Platform status for thinking blocks, the response blocks that hold Claude's reasoning, is stable across the Claude API, Amazon Bedrock, Amazon Bedrock (bedrock-runtime), Claude Platform on AWS, Microsoft Foundry, and Claude Models on Google Cloud in both its Anthropic managed and Google managed forms. The feature is eligible for zero data retention (ZDR), with the qualification that restrictions apply to Covered Models.